**Q: Could upgrading self-hosted Claude Managed Agents from 0.17.0 actually make access control looser without anyone touching it?**

Yes, in two setups, and both apply to upgrades from 0.17.0 or earlier.

The first is an identity issuer that other organizations share, such as Google or GitHub Actions. Unless you limit who gets a role, strangers might be able to sign in, or your server might not start.

The second is a service of yours that verifies agent tokens. Its rules need updating for the new claims. If you leave them as they are, a deny rule written on `sub` lets tokens through.

If you have either setup, put the fix on your upgrade plan: limit roles for the shared issuer, and update the verifying service's rules.